Amazon Bedrock (bedrock-runtime included) and Claude Models on Google Cloud (Google managed) have no workspaces. That affects the token a Claude refusal returns for a discounted retry on another model: with no workspace available, these platforms attach it to the caller identity instead. The token in question belongs to fallback credit, a Messages API feature offered there in beta under `fallback-credit-2026-07-01`.